A fitness-coaching app has two background jobs that label its coach assistant. Now and then one job's label vanishes, though both jobs logged success. During a busy burst, a request also came back with a 429.

Both symptoms follow from how Claude Managed Agents (beta) treats updates to an agent, the versioned configuration behind the coach. The jobs use the Python SDK and leave out `version`:

```python
client.beta.agents.update(
    agent.id,
    description="Plans weekly workouts.",
)
```

Without `version`, an update is applied whatever the agent's current version is. If two concurrent updates set the same field or the same `metadata` key, the later value stays and neither caller sees an error. The 429 has a separate cause: a request can fail that way when too many writes reach the agent at once.

To make a collision visible, each job can send the version it last read, so that a stale write returns a 409.